Late one evening Fatima edited the permission rules in her Claude Code `settings.json` and left a syntax mistake behind. The next morning in VS Code, Claude Code behaved as though her rules did not exist, and nothing in the rules themselves looked wrong.

For Claude Code in VS Code, version 2.1.94 (April 7, 2026) added a warning banner for this case. The banner appears when `settings.json` files fail to parse, so that users know their permission rules are not being applied. For Fatima it means two things: the file is malformed, and the rules in it are not in force. Her next step is to open the file and correct the JSON so that it parses. The release listed the banner as a VS Code addition.